`googlecloud.NewClient(ctx, cfg)` constructs an Anthropic Go SDK client for Claude Models on Google Cloud (Anthropic managed). This client is in beta. Its `cfg` argument is a `googlecloud.ClientConfig` value, and the workspace is set either with `WorkspaceID` on that config or with the `ANTHROPIC_GOOGLE_CLOUD_WORKSPACE_ID` environment variable.

```go
import "github.com/anthropics/anthropic-sdk-go/v2/googlecloud"
```